An enterprise platform administrator is filling in a comparison table of Claude models for his engineers. One column covers how long data is kept, and he is about to copy the Claude Opus 5 entry into the Claude Opus 5.6 row.

The two rows differ. Claude Opus 5 is compatible with Zero Data Retention (ZDR). Claude Opus 5.6 requires 30-day data retention by default.

Opus 5.6 has a limited exception: eligible enterprises can use it with ZDR for their own internal use and for products whose users can't prompt Claude. An employee-only tool counts as internal use, whereas a customer-facing chat where users write prompts to Claude fits neither case. The administrator should therefore list 30 days as the Opus 5.6 default and note the exception beside it. The Claude Help Center article "Covered Models" at https://support.claude.com/en/articles/15425695 explains more.